**Putting management's outlook first**

Of all forward-looking data points, management guidance is the most actionable one for an analyst, in the view of the S&P Global tear-sheet skill. Placing it among operating highlights would bury it. So if management provided forward guidance, it takes the lead position among the Recent Earnings Highlights bullets of the equity research tear sheet, and that first bullet is marked with the prefix "Guidance:" set in bold.